# Timeline: A Zoom Meeting SDK Bot Starts Recording, Drops Out and Returns

This sequence follows the example code in the Zoom plugin's Meeting SDK Bot (Linux) guide.

**Starting to record.** In the guide's `startRecordingWithFallback` example, no method is started without a check that returns `SDKERR_SUCCESS`. `CanStartRawRecording()` guards `StartRawRecording()`. `CanStartRecording(true)` guards `StartRecording()`, whose arguments are a timestamp and a local file path. `CanStartCloudRecording()` guards `StartCloudRecording()`.

**The connection weakens.** The callback `onMeetingStatusChanged` reports `MEETING_STATUS_RECONNECTING`. The bot takes no action beyond logging "Connection lost, SDK is reconnecting...".

**The connection fails.** A status of `MEETING_STATUS_FAILED` or `MEETING_STATUS_DISCONNECTING` sends control to `handleDisconnection`, the bot's own retry routine.

**The bot waits.** The example doubles its delay on each attempt, and the guide lists three replacements. Linear backoff multiplies the base delay by the attempt number. Capped exponential backoff uses `std::min` to hold the wait to 30000 ms, or 30 seconds. Jittered backoff adds `rand() % 1000` milliseconds to avoid a thundering herd, in which many clients retry together.

**The bot rejoins.** It checks its OBF token, the credential for joining "on behalf of" a user, and calls the join routine with cached values:

```cpp
if (isOBFTokenExpired()) {
    cout << "[RECONNECT] OBF token expired, fetching new one..." << endl;
    // TODO: Call REST API to get fresh OBF token
}

bool success = joinMeetingWithRetry(
    cachedMeetingNumber,
    cachedPassword,
    cachedOBFToken,
    cachedBotName
);
```

The refresh of an expired token from the REST API should come first, but it remains a TODO that the developer must fill in.

**The outcome.** If `success` is false, the bot runs `cleanup()` and calls `notifyFailure("Reconnection failed")`. If the bot gets back in, `MEETING_STATUS_INMEETING` arrives and the reconnection counter returns to 0.